**Q: If I botch the header rule on our gateway, does Claude for Government just ignore the bad value and let everyone in? That possibility worries me.**

A malformed `Anthropic-Allowed-Tenant-Ids` header, the proxy-injected list of tenants allowed from your network, is rejected instead of ignored. Claude for Government answers with HTTP 400 and the error code `tenant_restriction_header_invalid`. The design is deliberate: a misconfigured proxy should fail visibly rather than silently pass everything through. Two mistakes do not surface this way, however. A request that arrives with no such header is unrestricted, and an appliance that appends instead of overwriting still lets ordinary traffic work, so test for both before a broad rollout.